An organization owner at Priya's agency has written to say that a setting on her team looks wrong. Priya is a tenant administrator for Claude for Government, meaning she manages the deployment across all organizations, and her habit so far has been to ask owners for screenshots of their screens.

Screenshots are unnecessary, because a tenant administrator can open any organization's admin view directly. The admin view is the organization admin portal, where an organization's users, seats, and settings are managed. Priya has two routes to it from the tenant admin portal. She can go to the Organizations page, which lists every organization in the tenant, and open that organization's admin view from there. Or she can use the **Switch to org view** link, which sits at the bottom of every tenant admin page.